`CHANGELOG.md` is the file to read in a new release of self-hosted Claude Managed Agents before upgrading a server that uses workload authorization grants (WAG). Grants are a beta feature in which the server signs a short-lived JWT identifying an agent and trades it at an authorization server for an OAuth access token. The operator looks through the changelog for changes to grants, then reports those changes to the administrator of each authorization server involved.